A startup's technical co-founder is working through a launch checklist for a Claude apps gateway on a fresh AWS account. IAM permissions are in place, and he is searching the console for a switch that turns on access to Anthropic's models.

In commercial regions, Amazon Bedrock enables model access by default. For a Bedrock upstream, the `provider: bedrock` entry in `gateway.yaml` that routes inference to AWS, the remaining account-level gate is Anthropic's one-time use case form.

If someone in the AWS account has already submitted the form, this step is done. Since nobody has used his account yet, he opens the Amazon Bedrock console, selects an Anthropic model from the Model catalog, and completes the form. The gateway's principal still needs its own IAM permissions, which are a separate part of the setup.